**Five habits for running agent and customer co-browsing**

When support agents can see a customer's browser, five areas call for attention. Customers should be told clearly what is visible, and their consent should be obtained. Sensitive fields should be masked selectively, sessions should be logged, and agents should be trained. These five items, titled clear privacy disclosure, selective masking, session logging, agent training and customer consent, make up the best practices list for the Zoom Cobrowse SDK in the Zoom plugin's customer support co-browsing guide.